To see what the server sent back besides the reply itself, a developer on a farm-equipment support bot has started routing Claude traffic through a debugging proxy. It works, but it is one more process to run just to read response headers.

The Anthropic Python SDK exposes raw HTTP headers and other response metadata directly. Insert `.with_raw_response` between `client.messages` and `.create`, keeping the usual arguments:

```python
import anthropic

client = anthropic.Anthropic()
raw = client.messages.with_raw_response.create(
    model="claude-opus-5-6",
    max_tokens=1024,
    messages=[{"role": "user", "content": "Hello"}],
)
print(raw.headers.get("request-id"))
```

What comes back is a raw response rather than a `Message`. Its `headers` attribute is read with `.get(...)` and a header name, here `request-id`. When the bot also needs Claude's answer, `raw.parse()` supplies the `Message` object from the same call.